Some work made in Claude is meant to leave it, like a file to download or an export to PowerPoint or Google Docs. Other work is meant to stay in Claude, on a page where teammates can open it and edit it together. Only the second kind is an artifact. Appearing beside the chat is therefore not enough to tell the two apart; the shareable, editable page inside Claude is the test.